Finding out what is most common inside a picture, with the answer displayed as a pie chart, is one result of combining charts and images in a single app. That example comes from the README of the Claude Financial Data Analyst, Anthropic's Next.js quickstart for analyzing financial data via chat, which mentions it after listing several non-financial adaptations of the assistant.